# Worked example: finding a skill with registry-browser

A lawyer who uses the Legal Builder Hub plugin (`legal-builder-hub` in Anthropic's anthropics/claude-for-legal repository) wants a community legal skill for project management. The plugin's registry-browser skill searches watched registries, which are collections of such skills, and accepts an optional search query:

```
/legal-builder-hub:registry-browser project management
```

The skill keeps a local copy of the registry index in `references/registry-cache.json` so that browsing is fast. Suppose the copy is ten days old. That is more than 7 days, so a refresh is due. Had it been three days old, the lawyer could still have obtained a refresh by requesting one.

Next, the query is compared with skill names and descriptions by simple keyword match. The skill's reasoning is that the registries are small enough that fuzzy search is overkill. If a registry organizes its skills by category, the lawyer can browse by category as well.

Results follow this template, with the description taken from the frontmatter, the metadata block at the top of each skill's `SKILL.md` file:

```markdown
## Search: "[query]"

**Found [N] skills across [M] registries:**

### [skill-name]
**From:** [registry name]
**Description:** [from frontmatter]
[View full SKILL.md] [Install]
```

One match looks promising, so the lawyer chooses "view full SKILL.md". The skill tells Claude to fetch and show the whole file at that point. The lawyer reads it before deciding whether to install, which the skill sums up as "No surprises."